The team behind an email autoresponder for a hotel chain has accumulated several Claude models across its services. Before a cleanup, the lead engineer wants to know which of them can answer straight away, with no reasoning step up front.

Turning off thinking is a stable Claude Platform feature that does this, and it is supported on these model IDs:

- `claude-opus-5`
- `claude-opus-4-8`
- `claude-opus-4-7`
- `claude-opus-4-6`
- `claude-opus-4-5-20251101`
- `claude-sonnet-5-5`
- `claude-sonnet-5`
- `claude-sonnet-4-6`
- `claude-haiku-5-5`
- `claude-haiku-4-5-20251001`

The engineer can compare each service's model against that list. Three entries carry a condition: Claude Opus 5 and Claude Haiku 5.5 take `{"type": "disabled"}` as the `thinking` value, Claude Sonnet 5.5 takes `{"type": "between_tools"}`, and those three allow it only at `high` effort or lower.